**Worked example: adjusting a Notion credential after creation**

A team using Claude Managed Agents vaults (beta) stores a user's Notion key as an `environment_variable` credential, a type whose real value is swapped in for a sandbox placeholder at egress. Their Python SDK call restricts substitution to headers:

```python
env_credential = client.beta.vaults.credentials.create(
    vault_id=vault.id,
    display_name="Notion API key for sandbox",
    auth={
        "type": "environment_variable",
        "secret_name": "NOTION_API_KEY",
        "secret_value": "ntn_your-secret-here",
        "networking": {
            "type": "limited",
            "allowed_hosts": ["api.notion.com"],
        },
        "injection_location": {"header": True},
    },
)
```

The returned `auth.injection_location` has `header` as `True` and `body` as `False`. Both fields come back resolved even though only one was sent. The vault now has one more credential counting toward its limit of 20.

A teammate runs the script a second time. It returns a 409, because `secret_name` must be unique among the vault's active credentials and `NOTION_API_KEY` is taken.

Next the team experiments with locations. An update carrying `{"injection_location": {"body": true}}` enables the body and leaves `header` on, because update fields merge individually. A later update with `{"body": false}` in that object restores header-only behavior. Had they then sent `{"header": false}`, no location would remain enabled, and the API would answer with a 400.

Finally, someone proposes a different variable name. An update cannot do this, as `secret_name` is immutable, just like `mcp_server_url` on MCP credentials. The team archives the credential and creates a new one under the new name.